While reviewing the CI access setup for a fitness-tracking app, an engineer notices that the only check on who owns the repository is a piece of one long string, `repo:your-org/your-repo:ref:refs/heads/main`. She would like a second, separate check. The setup is a Workload Identity Federation (WIF) rule, which decides which GitHub Actions runs can exchange GitHub's identity token for an Anthropic access token to call the Claude API. The long string is the rule's `subject_prefix`, matched against the token's `sub` claim.

The token also carries a `repository_owner` claim. Adding `"repository_owner": "your-org"` under `claims` pins the owner explicitly:

```json
"match": {
  "subject_prefix": "repo:your-org/your-repo:ref:refs/heads/main",
  "audience": "https://api.anthropic.com",
  "claims": {
    "repository_owner": "your-org"
  }
}
```

This serves as a defense-in-depth check against edge cases in parsing `sub`.